**What linking Spotify actually exposes**

Andre teaches guitar and uses Claude for lesson plans, invoices and the occasional long chat about songwriting. He would like to link Spotify but wonders what he is handing over, and whether Spotify would get to read the rest of his chats.

Linking Spotify makes it a connected app, which gives Claude access to the app on Andre's behalf. Three limits come with that. Data from the connected app isn't used to train Claude's models. The app can't see his other conversations, so unrelated chats about invoices or lessons stay out of its view. And the link isn't permanent, because he can disconnect whenever he likes: he goes to Customize > Connectors, finds Spotify and disconnects it, and Claude stops accessing the app immediately.